**The `user_profile_id` argument in Python for `bedrock-mantle`**

`user_profile_id` is an argument of `client.messages.create(...)` on `AnthropicBedrockMantle`, the Python SDK client for Claude in Amazon Bedrock (`bedrock-mantle`). It takes the ID of an end customer's user profile, and the latest client sends it as a top-level body field.

```python
from anthropic import AnthropicBedrockMantle

client = AnthropicBedrockMantle(aws_region="us-east-1")

message = client.messages.create(
    model="anthropic.claude-opus-5-5",
    max_tokens=1024,
    messages=[{"role": "user", "content": "Hello, Claude"}],
    user_profile_id="uprof_011CZkZCu8hGbp5mYRQgUmz9",
)

print(message)
```

The AWS account making the call must first be linked to the organization that creates the user profiles.